**Tunnels REST API: supported operations**

The Tunnels REST API, served at `/v1/tunnels` on Claude Platform, covers three groups of operations for MCP tunnels:

- **Tunnels:** create, list and archive.
- **Certificates:** register CA (certificate authority) certificates.
- **Tunnel token:** reveal or rotate.

Because MCP tunnels on Claude Platform are in research preview, a developer has to request access before trying them. The request form is at https://claude.com/form/mcp-tunnels.